An organization whose LiteLLM, Portkey or Kong gateway forwards requests to Bedrock should not choose the `bedrock` path for the Claude Office add-in, and the same holds for Vertex and `vertex`. The add-in's counterpart is the gateway itself, so `gateway` is the correct path. The `vertex` and `bedrock` paths are for admins with no LLM gateway: they select the provider hosting their infrastructure, and the add-in authenticates to it directly. Because admins tend to get this wrong, the gateway question comes first in `/claude-for-msft-365-install:setup`.